**We stayed on Claude Opus 4.7 because newer models usually cost more. What would actually change with Claude Opus 5.6?**

The price per token would drop. The two models compare like this, with prices as input / output per million tokens:

| | Claude Opus 4.7 | Claude Opus 5.6 |
| :---- | :---- | :---- |
| Price | $5 / $25 | $4 / $20 |
| Context window | 1M | 1M |
| Max output (synchronous Messages API) | 128K | 128K |
| Thinking | Adaptive | Adaptive (always on) |
| Default effort (Claude API) | `high` | `medium` |
| Reliable knowledge cutoff | January 2026 | October 2026 |

Adaptive thinking lets the model decide how much to think, steered by the effort parameter. If your requests leave effort unset, they move from `high` to `medium` on Opus 5.6.